The cookbook-audit style guide in anthropics/claude-cookbooks says the Prerequisites & Setup part of a notebook should cover the general requirements that a user needs in order to succeed. Those include software requirements, for example python >= 3.11 and anthropic>=0.71, and non-software ones, for example working knowledge of Python or familiarity with RAG architecture. The guide's template sorts prerequisites under three labels: Required Knowledge, Required Tools and Recommended.